Lowering effort cut the wait on a podcast show-notes tool, and so did a tighter output format, and so did trimming the prompt. The developer is about to add the three savings together and announce the total. That total would be arithmetic that no run on the Claude API has confirmed.

With several latency changes, each is first measured alone against the current setup, which shows what each does by itself. The ones that helped are then measured together, because their effects don't simply add. The combined run, timed beside the current setup on the same episodes and checked on the project's quality eval, supplies the figure to report. When many levers compete, or when model and effort are both in play, a search over configurations is the option to consider.